# Worked example: a second message to a self-hosted Claude Code session

Priya's company is on a Team plan and is trying Claude Code self-hosted environments, a public beta for Team and Enterprise plans that runs cloud sessions on the organization's own hosts. A runner process on a Linux server picked up a session she started at claude.ai/code from her desktop, and Claude has finished its first turn. She is now on her laptop and wants Claude to add tests.

**Does the runner need a restart?** No. After the first turn the session remains attached and the runner remains up, so she leaves the server alone.

**Which machine can send the message?** Any machine where she is logged in to the `claude` CLI will do. It does not have to be the one that started the session, so she logs in on the laptop:

```bash
claude auth login
```

**What identifies the session?** The `--cloud` flag takes the bare ID, in either the `session_...` or `cse_...` form, or the session's claude.ai/code URL. She copies the URL and puts it where `<session-id>` stands:

```bash
claude -p "Add unit tests for the date parser" --cloud <session-id>
```

**How does she know it worked?** The command posts that one message, and the terminal prints `Sent to cloud session.` together with the session ID and a link for viewing the session. She reads Claude's reply at claude.ai/code.

Later that day Priya starts a different session on an Anthropic-hosted environment and wants to follow up there too. She types the same command with that session's ID, because `claude -p` with `--cloud` works identically for Anthropic-hosted and self-hosted sessions.